**Who executes each kind of tool in Claude Managed Agents?**

Anthropic's orchestration layer runs MCP tools, and Anthropic runs the prebuilt agent tools on the session's container in `cloud` environments. One kind of tool runs in your own application instead: the custom tool, declared with `"type": "custom"`.

```json
{
  "type": "custom",
  "name": "get_weather",
  "description": "Fetch current weather for a city.",
  "input_schema": {
    "type": "object",
    "properties": {
      "city": { "type": "string", "description": "City name" }
    },
    "required": ["city"]
  }
}
```

When the agent wants the weather, the city arrives as an input on `agent.custom_tool_use`. If the call is allowed, your code fetches the data and answers with `user.custom_tool_result`.